Running a scan, writing a project's threat model, chatting with Claude inside a project, and checking whether a fix landed all count as usage in Anthropic's vulnerability scanning feature for Enterprise plans. An organization estimating the bill should include each of these activities, not scans alone. The charge is the direct token cost of that work, with no platform fee added on top. This is the pricing model for Claude Security, which is in beta.